**Exercise: find five mistakes in this Linked billing plan**

A developer sketched how a Python back end would link customers with Linked billing, which is part of the Claude Platform OAuth beta. Read the plan, then check the answers.

> (a) Call `client.user_profiles.create` on every visit to the billing page, since `reference_id` removes duplicates. (b) Start the approval with an Anthropic SDK method. (c) Redirect the browser to the authorize URL with all the approval details in the query. (d) Send only `client_id`, `scope` and `state` as the details. (e) Add `offline_access` for linked customers later, leaving their connections untouched.

**Answers**

(a) Repeating a `reference_id` still yields a new user profile on each request. Create the profile once and save its `id`, such as `uprof_01HV9Z`, with the customer's record.

(b) No SDK covers `auth.claude.com`. Use HTTP, for example `httpx2.post("https://auth.claude.com/v1/oauth/par", json={...}, timeout=10)`; `httpx2` comes with the Anthropic SDK. Raise an error when `response.is_success` is false, and otherwise return the approval URL, `state` and `code_verifier` for storage.

(c) The details belong in that POST, called a pushed authorization request, which sends them from the back end. The redirect to `https://auth.claude.com/oauth/authorize` carries `client_id` and the `request_uri` from the response.

(d) The body also needs `"response_type": "code"`, the registered `redirect_uri`, `user_profile_id` to name the customer, a PKCE code challenge and a client assertion. `"connection_type": "organization_shared"` and `"connection_auth_target": "platform"` mark it as Linked billing.

(e) Moving a linked customer from `billing:attribution` to `billing:attribution offline_access` creates a new connection that replaces the old one. The longer scope returns a refresh token too and needs **Offline access** turned on for the app. Whether you need the token depends on how your back end bills.